`claude-2.0`, `claude-2.1`, and `claude-3-sonnet-20240229` are the IDs of Claude 2, Claude 2.1, and Claude Sonnet 3. All three were deprecated on January 21, 2025 and retired on July 21, 2025 on Anthropic-operated platforms, including the Claude API, where requests to them fail. Anthropic maps them to these recommended replacements:

| Retired model | Recommended replacement |
| --- | --- |
| `claude-2.0` | `claude-opus-4-8` |
| `claude-2.1` | `claude-opus-4-8` |
| `claude-3-sonnet-20240229` | `claude-sonnet-5-5` |